**The `store` block in the Claude apps gateway**

`store` is one of the five required blocks in `gateway.yaml`, the YAML file that configures a Claude apps gateway deployment. It points the gateway at a PostgreSQL database, where the gateway keeps device grants and rate-limit counters. Inside the block, `postgres_url` is the only field you must set. Its value is a URL with the `postgres://` or `postgresql://` scheme that names exactly one host; a comma-separated list of hosts isn't accepted. Reference the URL through an environment variable instead of writing it in the file:

```yaml
store:
  postgres_url: ${POSTGRES_URL}
```